**`/auto-mode-setup` in Claude Code**

`/auto-mode-setup` is a command that Claude Code 2.1.304 added. It runs a guided setup that reads the user's project and recent sessions in order to teach auto mode, one of Claude Code's permission modes, about the user's environment.

```
/auto-mode-setup
```

The 2.1.304 changelog says the command is now also available on Bedrock, Vertex, Foundry, the Claude apps gateway and sessions that have telemetry disabled.